**Effort levels vanished after I pointed Claude Code at a Bedrock ARN. The model supports them, so what happened?**

Claude Code enables features like effort levels and extended thinking by matching the model ID against known patterns. Provider-specific IDs, such as Amazon Bedrock ARNs or custom deployment names, often don't match those patterns, which leaves supported features disabled.

Declare the features with the pinned model's `_SUPPORTED_CAPABILITIES` variable:

```bash
export ANTHROPIC_DEFAULT_OPUS_MODEL_SUPPORTED_CAPABILITIES='effort,thinking'
```

Make the list complete. When the variable is set, Claude Code enables the listed capabilities and disables the unlisted ones for that pinned model, so this example turns on effort levels and extended thinking and turns off the rest, such as `max_effort`. When the variable is unset, Claude Code falls back to built-in detection based on the model ID.